**Picking a `name` for my issuer: anything to think about before launch?** *I'm writing the single sign-on entry for our self-hosted Claude Managed Agents server and was about to type `test-idp` for now.*

Choose a name you can keep. The server records the issuer entry's `name` as part of the creator of each resource, so it shouldn't change after people have created resources. A placeholder such as `test-idp` would have to stay once real use begins.

```yaml
auth:
  issuers:
    - name: okta
```

You will also see the value in your logs. Whenever a token authenticates a request, the server logs `auth=oidc`, the issuer's `name`, and the caller's subject, written as `sub=`. A short label that identifies the provider makes those lines easy to read.